When a Claude Managed Agents agent spawns session threads, two details can be read through Terraform. The first is whether it may define unsaved inline agents at spawn time, reported by `inline_agents`. The second is which saved agents it may spawn, listed in `predefined_agents` with every one resolved to a specific version. Both attributes are read-only, and the Anthropic Terraform provider's `anthropic_beta_agent` data source places them in `multiagent.multiagent_20261001.subagents.enabled`.